**Q: I've always assumed that pushing `managed-settings.json` to every laptop is the only way to control Claude Code centrally. Is that still true?**

It isn't the only way if your organization uses Claude Desktop third-party (3P) and the Enterprise Admin Console. You can stop deploying `managed-settings.json` by moving most of its settings into the console and then removing the file from developers' computers. From then on, developers receive your settings when they sign in to your organization from Claude Code, in the terminal or in VS Code.

Removing the file matters: while a computer has Claude Code managed settings that don't name your organization, Claude Code ignores the console. If one of your settings is something the console can't set, keep the managed settings and name your organization in them.